Beta headers on the Claude API open access to experimental features and new model capabilities before those become part of the standard API. One example is `thinking-display-titles-2026-12-01`, the required header for thinking titles, which are short status lines streamed on the Messages API while Claude thinks. In the Python SDK, the header is passed as `betas=["thinking-display-titles-2026-12-01"]` to `client.beta.messages.stream`.